**Q: I assumed Claude Code checks my plugin manifest against whatever `$schema` points to, and that values in `metadata` could change how the plugin loads. Is that right?**

Neither assumption holds. In `.claude-plugin/plugin.json`, `$schema` takes a JSON Schema URL that gives your editor autocomplete, and Claude Code ignores the key at load time. To check a manifest, run `claude plugin validate ./my-plugin` instead.

The `metadata` key is a free-form object reserved for your own data, such as catalog or entitlement fields. Claude Code never reads it, so use it only for information that matters on your side:

```json
{
  "name": "deploy-tools",
  "metadata": { "catalogId": "cat-123" }
}
```